The canvas-design skill, found at skills/canvas-design/SKILL.md in Anthropic's anthropics/skills repository, gives Claude a check to apply while refining an artwork. If its instinct is to call a new function or draw a new shape, Claude is to stop and ask a question instead: "How can I make what's already here more of a piece of art?" The check belongs to the second pass, in which Claude returns to the code to polish a canvas it has already created.